An AWS account with zero data retention is the wrong account to use for this setup, and so is an account where EFS already covers the company's own Claude traffic. The setup in question is becoming an Enterprise Frontier Safeguards (EFS) platform on Amazon Bedrock. Its steps disable EFS and Enterprise Data Controls at the account level, and zero data retention could be lost along with them.